The eval-audit-and-sweep skill in Anthropic's `anthropics/cwc-workshops` repository suggests a preliminary step before going further with an eval audit: consider running the eval once end-to-end on the cheapest available model, or search for results from previous trials. According to the skill's `audit.md` guide, a surprising number of discussions about eval quality turn out to concern code that does not currently run.